**Reply to a colleague: "Can we give the ZDR customer a fresh profile?"**

You asked whether we can delete a customer's user profile and create a clean one now that they are leaving Enterprise Frontier Safeguards (EFS) for zero data retention (ZDR) on our Claude Platform account. My recommendation is to leave the profile alone.

The eligibility mark on that profile covers EFS and ZDR together. For a customer leaving EFS altogether, we have two ways to get rid of the mark: remove it while keeping the profile, or delete the profile so the mark goes with it. Both come paired with moving the traffic off EFS. Neither suits this customer, because they need the mark for ZDR.

What they need is a routing change only. We send their requests through the workspace for ZDR traffic, unless the rules for stopping ZDR apply to them, and the mark remains where it is.

There is also a general rule against your plan: while we still serve a customer, their user profile shouldn't change. Should a replacement prove necessary, two conditions hold.

1. The replacement has to fall within the limit on changes.
2. The order is fixed. We move the customer to a new, approved user profile first and delete the old one afterward. Deleting first would strip the mark that their ZDR depends on.

If you have a reason that makes replacement unavoidable, send it over and we can check it against the limit. Otherwise I'll schedule only the traffic move.